Reordering a Claude Slides deck without a mouse is done through two menu commands, "Move left" and "Move right." To reach them, put focus on the slide in the list of thumbnails and open its menu, which also holds "Duplicate slide," "Add slide after," "Skip slide," and "Delete slide." The shortcut for that menu is Shift+F10 on Mac and Windows. Windows users whose keyboard has a Menu key, the key that opens what a right-click would show, can press it instead.